`ArchiveWorkspace` and `ArchiveAgent` share a verb and a route pattern on Claude Platform on AWS, but CloudTrail classifies them differently. `ArchiveWorkspace` is the IAM action for `POST /v1/organizations/workspaces/{id}/archive`, and it is a Management event, meaning a control-plane operation. `ArchiveAgent` is the IAM action for `POST /v1/agents/{id}/archive`, which archives a Claude Managed Agents agent, and it is a Data event, meaning a data-plane operation. Both belong to the `aws-external-anthropic` namespace.